`stop_reason`, `outcome_evaluations` and credential secrets are absent from Claude Managed Agents webhook bodies by design. Payloads are thin, holding the event type and resource IDs, so a handler fetches the resource for anything more. With the Python `anthropic` SDK, where `event` comes from `client.beta.webhooks.unwrap()`:

```python
data = event.data
match data.type:
    case "session.status_idled":
        session = client.beta.sessions.retrieve(data.session_id)
```

The retrieved session object has no `stop_reason` field. To get that value, list the session's events and read the latest `session.status_idle` event.